A finance analyst at a large company bills each department for its AI coding usage, and the internal rate includes a markup over the base price. She asks the platform team whether the tooling can reflect that higher rate. Since Claude Code 2.1.271 it can. That release added support for a `multiplier` above 1, with a ceiling of 10, intended for marked-up internal chargeback rates, meaning the prices one part of a company charges another.

The platform team can set the value in either of two places: the `modelPricing` managed setting, or the `pricing` block of the Claude apps gateway. Any markup she proposes has to fit within the limit, because 10 is the highest multiplier supported.